**SDK versus manual WebSocket in the zoom-rtms skill**

The zoom-rtms skill, part of the partner-built Zoom Plugin for Claude, labels the choice between the SDK and a manual WebSocket implementation as the decision point for Zoom Realtime Media Streams (RTMS). By its comparison, the SDK handles WebSocket complexity, reconnects automatically, takes less code and is best for most use cases. The manual approach gives full protocol control, leaves reconnection for the developer to build, takes more code and is best for custom requirements.